Token in hand, an IT administrator at a small college is ready to test live Zoom events from a script. What she lacks is the address to connect to and the values that belong in it.

The WebSocket guide in the Zoom plugin, found in Anthropic's knowledge-work-plugins repository, gives the connection URL:

```
wss://ws.zoom.us/ws?subscriptionId={SUBSCRIPTION_ID}&access_token={ACCESS_TOKEN}
```

Two query parameters have to be filled in. The first, `subscriptionId`, is her WebSocket subscription ID from Marketplace. The second, `access_token`, is a valid Server-to-Server (S2S) OAuth access token. The guide's client class builds the address from stored values and opens the socket with it:

```javascript
const wsUrl = `wss://ws.zoom.us/ws?subscriptionId=${this.subscriptionId}&access_token=${this.accessToken}`;
this.ws = new WebSocket(wsUrl);
```

Because the token is part of the URL, the guide's refresh logic reconnects whenever it obtains a new token for an existing socket.